**Which text boxes have to share a font size under the Pitch Agent's formatting rules?**

All text boxes at the same hierarchy level should use identical font sizes, according to the pitch-deck skill in Anthropic's Pitch Agent plugin, in the anthropics/financial-services repository. Its formatting standards spell out the pairings. "Segments Included" content matches "Segments Excluded" content, and "Definition" content matches "Scope Rationale" content. Bullets in the left column match bullets in the right column. All label boxes match each other, and all section headers match each other. One exception applies: sub-bullets or secondary text may use a smaller font than primary bullets, provided that choice is consistent across all boxes.